**Q: My understanding is that ordinary Binder Gauntlet work doesn't require the High-risk Use add-on. Correct? And what about a toxin target?**

Correct on the first point. The guide for Binder Gauntlet, the miniprotein binder design skill in anthropics/life-sciences, states that it does not need the program's High-risk Use add-on. Its kind of work, de novo binder design against a human therapeutic target with open-source tools, runs on the Standard Use grant.

A toxin is another matter. The guide treats toxins, pathogen proteins and anything your institution handles under enhanced containment as a different project. For those, it gives two instructions. Ask your program contact before you declare such work, and do not run it under the guide's statement.